The session token in the anthropics/claude-quickstarts OpenShell demo is the per-session credential given to the Claude Managed Agents worker, and the demo's README says to treat it as readable by the agent. It sits in the worker's memory, while the agent's shell runs arbitrary bash as the same user. An agent holding the token can send its own session any event the token allows, not only tool results. It can also stop its own work item, the queue entry for the session's run.